**Q: Our organization has zero data retention on the Claude API. I assumed changing a Workspace's safeguards storage couldn't affect retention at all. True?**

That assumption is mistaken. `safeguards_storage`, a sub-field of a Workspace's `inference_data_privacy`, sets where data retained by Anthropic's safeguards systems goes. For organizations with zero data retention, the value has these effects:

- Changing to `external` turns retention on.
- Setting `none` turns retention off and detaches this field's External Storage.
- Changing to `internal` must be done in the Console.

`none` is also the default for these organizations when the field is omitted. The setting appears in the beta Create Workspace endpoint (`POST /v1/organizations/workspaces`), where `inference_data_privacy` requires `efs-2026-10-01` in the `anthropic-beta` header.